A solutions engineer at a consulting firm is writing an internal guide for colleagues who will use Claude with contracts kept in Ivo. He wants to list, by exact name, everything the connection gives Claude to call.

The Ivo plugin, listed in the Claude marketplace, provides four tools:

```
GetRoomRows
GetRooms
PollPromise
QueryRepository
```

His guide should give all four, spelled as shown: `GetRoomRows`, `GetRooms`, `PollPromise` and `QueryRepository`. The plugin as a whole connects Claude to Ivo so that users can ask contract questions, compare terms, and retrieve extracted data with supporting quotes. It also includes a skill called `renewal-calendar` for building renewal calendars, which is not one of the four tools. Colleagues following the guide will need a paid Ivo account with Intelligence access and permission to the relevant contract rooms, and they connect with their workspace's MCP URL and OAuth.